Copying the reference configs left an orchard supplier's developer with two entries, `docs` and `search`, that match nothing on the company network. The only server that Claude Enterprise needs is a harvest-planning MCP server.

Those entries are example routes for an MCP tunnel on Docker Compose. A route is a name for one internal server, and the stack needs at least one. Replace the examples with your own and list each route twice. The URL goes under `routes` in `config/mcp-proxy.yaml`:

```yaml
routes:
  harvest: http://10.0.12.7:9000
```

The name alone goes under `servers` in `config/tunnel-client.yaml`:

```yaml
servers:
  - name: harvest
```

If the supplier later deploys another install of this existing tunnel, that install uses the same routes.